**Who to ask about changing a spend limit**

A Claude Enterprise user whose individual spend limit is too low needs the person who sets these limits, and the same is true when a group's limit or the whole organization's limit needs changing. The answer does not vary by level. Organization, group and individual limits are managed in Organization settings → Usage, and raising a group or individual limit never lets a user exceed the organization-level one. At all three levels, the role that sets the limit is the Primary Owner or an Owner.